Passing three weak unit tests does not show that a function is right, since it may still be wrong on every edge case. One way to probe an eval's grader for this weakness is to feed it an answer that looks plausible but is intentionally incorrect and verify that it is rejected. Anthropic's eval-audit-and-sweep skill recommends this for test-based and substring graders, and cites double-digit score drops for several models after community efforts expanded the tests in popular code-generation benchmarks, where subtly broken code had been passing. Its `audit.md` checklist names the check "Not too lenient."